How long a Claude Code hook takes to run, whether its output JSON is valid, and what its exit code means are questions that can be answered before deployment. One script covers all three, and it also captures environment file output and sets up the `CLAUDE_PROJECT_DIR` and `CLAUDE_PLUGIN_ROOT` environment variables for the run. That script is `test-hook.sh`, part of the hook-development skill in the plugin-dev toolkit of the anthropics/claude-plugins-official repository.